**Which request lists skills on my platform?**

List Skills is `GET /v1/skills`, a paginated method in the beta part of the Claude API reference. The requests below all end in `/v1/skills` and send `anthropic-version: 2026-10-21`. The host and the credentials depend on where you reach Claude.

**Calling the Claude API directly?** Use `api.anthropic.com` and send your API key as a bearer token.

```bash
curl https://api.anthropic.com/v1/skills \
    -H 'anthropic-version: 2026-10-21' \
    -H "Authorization: Bearer $ANTHROPIC_API_KEY"
```

**Working on Claude Platform on AWS?** Sign the request with AWS SigV4, include the session token, and name the workspace in the `anthropic-workspace-id` header.

```bash
curl https://aws-external-anthropic.$AWS_REGION.api.aws/v1/skills \
    -H 'anthropic-version: 2026-10-21' \
    --aws-sigv4 "aws:amz:$AWS_REGION:aws-external-anthropic" \
    --user "$AWS_ACCESS_KEY_ID:$AWS_SECRET_ACCESS_KEY" \
    -H "x-amz-security-token: $AWS_SESSION_TOKEN" \
    -H "anthropic-workspace-id: $ANTHROPIC_AWS_WORKSPACE_ID"
```

**Running on Google Cloud (Anthropic managed)?** The project and the workspace are part of the URL, and the bearer token is an access token printed by gcloud.

```bash
curl https://claude.googleapis.com/v1/projects/$ANTHROPIC_GOOGLE_CLOUD_PROJECT/locations/global/workspaces/$ANTHROPIC_GOOGLE_CLOUD_WORKSPACE_ID/invoke/v1/skills \
    -H 'anthropic-version: 2026-10-21' \
    -H "Authorization: Bearer $(gcloud auth application-default print-access-token)"
```

**Deployed through Microsoft Foundry?** The resource name goes in the hostname, the path gains an `/anthropic` prefix, and the key travels in an `api-key` header.

```bash
curl https://$ANTHROPIC_FOUNDRY_RESOURCE.services.ai.azure.com/anthropic/v1/skills \
    -H 'anthropic-version: 2026-10-21' \
    -H "api-key: $ANTHROPIC_FOUNDRY_API_KEY"
```

Two contrasts are easy to mix up. The workspace ID is a header in the AWS request and a URL segment in the Google Cloud request. The direct Claude API and Google Cloud requests both use `Authorization: Bearer`, but the first carries an Anthropic API key and the second carries a gcloud access token.